# Worked example: auto memory in a TypeScript Agent SDK agent

A developer builds a refactoring agent with the Claude Agent SDK and wants to know what it remembers between sessions. The starting code loads CLAUDE.md, skills, hooks, and permissions from `~/.claude/` and from the working directory's `./.claude/`:

```typescript
import { query } from "@anthropic-ai/claude-agent-sdk";

for await (const message of query({
  prompt: "Help me refactor the auth module",
  options: {
    settingSources: ["user", "project"],
    allowedTools: ["Read", "Edit", "Bash"]
  }
})) {
  if (message.type === "assistant") {
    for (const block of message.message.content) {
      if (block.type === "text") console.log(block.text);
    }
  }
}
```

**Step 1: reading memory.** Auto memory is a directory at `~/.claude/projects/<project>/memory/`. Its contents are loaded into the system prompt when the session starts. Neither `"user"` nor `"project"` causes this, because auto memory loads independently of `settingSources`.

**Step 2: writing memory.** The developer looks for a memory tool to add and finds none, since the agent does not use a dedicated one. New memories are saved with the standard `Write` and `Edit` tools, and those tools must be enabled for saving to work. The list above names `Edit` but not `Write`, so the developer makes sure that `Write` is enabled as well.

**Step 3: a run with no memory.** For a clean test, the developer first tries `settingSources: []`. User, project, and local settings disappear, but the saved memories still reach the system prompt. Two switches do disable auto memory: `autoMemoryEnabled: false` in settings, and `CLAUDE_CODE_DISABLE_AUTO_MEMORY=1` in `env`. The developer sets the `env` variable and reruns the test without the stored memories.